**Q: Could someone show me a full config for blocking the shell commands that skills run on load? I'm on a Mac using Claude Code.**

On macOS and Linux, this entry in `.claude/settings.json` runs a blocking script in exec form on the `PreSkillShellCommand` event:

```json
{
  "hooks": {
    "PreSkillShellCommand": [
      {
        "matcher": "Bash|PowerShell",
        "hooks": [
          { "type": "command", "command": "${CLAUDE_PROJECT_DIR}/.claude/hooks/block-rm.sh", "args": [], "onFailure": "block" }
        ]
      }
    ]
  }
}
```

The script, here `block-rm.sh`, blocks a command by exiting 2 or returning `permissionDecision: "deny"`. The matcher covers both tools that run these commands, and `onFailure: "block"` stops the command if the hook fails or times out. On Windows, replace `command` and `args` with Windows values. Update to Claude Code v2.1.332 or later before adding the entry.